**Running linters on file edits in Claude Code**

Automatic code quality enforcement in a Claude Code plugin can be set up by running a linter or formatter whenever files are edited. The hook goes under the PostToolUse event, matches the Write and Edit tools with "Write|Edit", and is of type "command", so it executes a script rather than evaluating a prompt:

```bash
bash ${CLAUDE_PLUGIN_ROOT}/scripts/check-quality.sh
```

Within the hook-development skill of Anthropic's plugin-dev plugin, references/patterns.md presents this configuration as the Code Quality Checks pattern.